`stream.GetFinalMessage()` is an incorrect call in the Claude API Go SDK, because the stream has no method by that name. Code containing it should be rewritten to start with an empty `anthropic.Message{}` and pass every event to `message.Accumulate`.

```go
stream := client.Messages.NewStreaming(ctx, params)
defer stream.Close()
message := anthropic.Message{}
for stream.Next() {
    if err := message.Accumulate(stream.Current()); err != nil { log.Fatal(err) }
}
if err := stream.Err(); err != nil { log.Fatal(err) }
```

When the loop and the error check are done, `message.Content` has the complete response.